A plant manager wants the morning numbers prepared while everyone sleeps. His worry is what happens when the job meets an ambiguity at 2am: does it hang until someone wakes, or does it guess and hide the guess?

Claude for Manufacturing allows neither. Its unattended overnight run, called Chain 3, has three constraints in the plugin's `approval-gates.md` file. It cannot ask anything, it must not block, and it must not decide for the user.

The file adds two prohibitions: the run never applies silently, and it never presents a provisional figure as settled. It meets these by labelling such a result provisional, showing both sides verbatim and listing what it relied on as proposed, awaiting approval. The manager gets a page in the morning, and the open decisions remain his to accept or reject when he reads it.